**The AI Governance Plugin: purpose, users and safeguards**

Anthropic's claude-for-legal repository on GitHub includes the AI Governance Plugin, identified as `ai-governance-legal`. It supports four workflows of in-house AI governance counsel: use case triage, AI impact assessments, vendor AI review, and regulation-to-policy gap analysis. All of this rests on a team practice profile, which the plugin learns from the team's AI policy, a reference impact assessment, and its key vendor AI agreements.

Four groups of users are intended. Privacy counsel and AI governance counsel use it mainly for impact assessments, vendor AI review and regulatory gap analysis. Product counsel use it for use case triage and for launch review where the launch has an AI component. The general counsel (GC) and legal operations handle AI policy governance, escalation and board-level issues. Procurement and legal staff use it for vendor AI contract review.

The plugin's README divides the labor between software and lawyer: "Every output is a draft for attorney review — cited, flagged, and gated — not a legal conclusion." The plugin reads the documents, applies the team's playbook, finds the issues and drafts the memo. A lawyer then reviews, verifies and decides.

According to the README, three safeguards support that review. Each citation carries a tag for its source, so the lawyer can tell which ones came from a research tool and which need checking. Privilege markers are applied conservatively so that nothing waives by accident. Consequential actions, namely filing, sending and executing, wait behind explicit confirmation.